Finding the critical risks and important clauses in a legal document is one job, and deciding when an attorney should be brought in is another. A connector in the Claude marketplace is described as handling both: it scans legal documents in real time, advises on when to engage an attorney, and allows notes to be shared in advance, with all of this kept in a single workflow. These are the claims made in the listing for the LegalZoom connector.